**Keeping Claude Code on CLAUDE.md only**

Someone who wants Claude Code to load `CLAUDE.md` and have no `AGENTS.md` added can choose a mode in which the engine alone loads the instruction file and the plugin responsible for `AGENTS.md` adds nothing at all. That plugin is agents-md, built into Claude Code, and the mode is reached by giving its `instructionFiles` option the value `claude-md`. This differs from the option's default, `claude-md-or-agents-md`.